**`hooks/hooks.json` and hooks modules: one plugin per name in Claude Code**

`hooks/hooks.json` is the file that holds a Claude Code plugin's hooks, and a hooks module is another form of hooks that a plugin can load. Both are limited by manifest name, the `name` field in the plugin's manifest. For any given name, a single plugin registers the hooks in its `hooks/hooks.json`, and a single plugin loads a hooks module. A second enabled plugin with that name has those hooks left out.